**From reviewing code to extracting data: one team shape, two uses**

A lead agent with rostered specialists is a general arrangement in Claude Managed Agents (beta) multiagent sessions. In a software team the specialists work side by side on the same change. In a pipeline they work in sequence, each on the files that the previous stage left behind.

| Role | Code team | Document pipeline |
|---|---|---|
| First specialist | Concurrency reviewer reports findings | Extractor writes one JSON file per input document |
| Second specialist | Test writer adds and runs tests | Verifier checks each JSON file against its source document |
| Lead | Checks findings, fixes, summarizes | Applies corrections, writes the final table to `/mnt/session/outputs/` |

Models are chosen role by role. The code team can put its lead on `claude-opus-5-6` and both specialists on `claude-sonnet-5-6`. The pipeline's extractor needs to be fast, and Claude Haiku 5.5 (`claude-haiku-5-5`) is one example of a model for that role.

Files are what connect the stages. Each agent runs in a thread with a separate conversation history, and all threads see the same container filesystem. The verifier can open whatever the extractor wrote, but it cannot see what the extractor was told or said. A task such as "check the extraction" is therefore incomplete. Every task the lead sends needs the input path and the output path: for the verifier, the JSON file, the document it came from and the place for its results.

A verifier belongs in this kind of many-document job. An agent that answers questions one at a time should work out each answer itself, without a roster of checkers, unless the user explicitly asks for one.